How much of a hiring process can be handled from one conversation? Tomasz, who oversees HR at a freight company that recruits through Workable, asked this before letting his team try an AI connection. A link that covered only job postings would not have been worth the change to him.

The Workable listing on the Claude marketplace gives the scope. It describes the Workable MCP server, the component that connects an AI assistant to Workable, as having 40+ tools spanning the full hiring lifecycle. According to the listing, users can manage jobs, move candidates through pipeline stages, add reviews and comments, handle requisitions and offers, and access employee and HR data, all without leaving the AI interface. By that account the coverage runs from open positions through offers and also takes in data on existing employees, which was the breadth Tomasz was checking for.